**One metric, three names**

Reading back through a long session with Claude, a finance student noticed that he had written "operating margin" in his first prompt, "margins" in the third and "profitability" in the fifth, all while meaning the same thing. He could no longer tell at a glance whether his own requests lined up.

One of the habits for efficient financial prompting with Claude is to use consistent terminology throughout the analysis. The student should choose the exact metric name once, such as operating margin, and repeat that wording in every later prompt. The same goes for other items in his comparison: if he starts with "free cash flow" for Microsoft (MSFT), he keeps saying "free cash flow" when he moves on to growth rates or to another company.